**How to run a tool-use loop with the Anthropic Python SDK tool runner**

The tool runner is a beta helper in the Anthropic Python SDK that manages an agentic loop, in which Claude calls your functions and receives their results over many turns. These steps follow the Claude Cookbook tutorial "Automatic context compaction" (November 24, 2025), which requires Python 3.11 or higher, an Anthropic API key and Anthropic SDK 0.74.1 or later.

1. Decorate each function with `@beta_tool`. The decorator extracts the arguments and docstring and gives them to Claude as tool metadata.
2. Build the opening conversation. Import `BetaMessageParam` from `anthropic.types.beta` and annotate the list as `list[BetaMessageParam]`.
3. Call `client.beta.messages.tool_runner` with a model, `max_tokens`, the tool list and the messages.
4. Iterate over the runner. The `for` loop is what drives the work, and it hands you one Claude message for every turn.
5. Once the loop ends, take the closing text from the last message with `message.content[-1].text`.

```python
import anthropic
from anthropic import beta_tool
from anthropic.types.beta import BetaMessageParam

@beta_tool
def get_next_ticket() -> dict:
    """Retrieve the next unprocessed support ticket from the queue."""
    ...

client = anthropic.Anthropic()
MODEL = "claude-sonnet-4-6"
tools = [get_next_ticket]

messages: list[BetaMessageParam] = [
    {"role": "user", "content": "Begin by fetching the first ticket."}
]

runner = client.beta.messages.tool_runner(
    model=MODEL,
    max_tokens=4096,
    tools=tools,
    messages=messages,
)

for message in runner:
    print(message.usage.input_tokens)

print(message.content[-1].text)
```

The `...` marks the function body that you supply. This call leaves out `compaction_control`, the parameter that replaces a long history with a summary once a token threshold is exceeded, so the runner keeps the full conversation history for the whole run.